**"User-created skills" and the "Create skills" capability**

"User-created skills" is the main switch for personal skill creation in a Claude organization, and the "Create skills" role capability sits beneath it. With the organization setting off, users can't create or upload their own skills whatever their role, although Owners can still provision skills for the organization. With it on, Enterprise plan users on custom roles also need "Create skills" on their role.